**Where did `external_id` go?**

*Upgraded the Anthropic Python SDK, and `external_id` is gone from beta user profiles. So is `trust_grants`. Replacements?*

Version 2.18.0, dated 2026-12-07, removed three things from the beta user profiles resource: `trust_grants` along with its type, `external_id`, and `external_user_onboarded_at`. Each has a successor. Use `programs` in place of `trust_grants`. Use `external_user_details.reference_id` in place of `external_id`. Use `external_user_details.onboarded_at` in place of `external_user_onboarded_at`. The last two moved under the `external_user_details` object and changed names, so search your code for both old identifiers. Remove any import of the `trust_grants` type too, since it left the SDK in that release.